**No Connect tokens on the page, and setup needs repair**

You open a Claude Enterprise MCP tunnel's page in claude.ai and cannot find **Connect tokens**, or you notice **Beta token** or a **Beta** badge. That makes it a research preview tunnel, so its release number decides what comes next. At 3.0.0 or above, the setup repair instructions apply. Below 3.0.0 they do not, and the team either gets in touch with its Anthropic account team or follows "Upgrading from research preview."